Femi looks after a Claude Code self-hosted runner, and his team's settings restrict Claude's GitHub tools by naming them. After an update, sessions on the runner can no longer use the runner's built-in `gh api`, and a teammate asks him to restore it.

The behavior is deliberate. Since Claude Code 2.1.328, the self-hosted runner's built-in `gh api` is off by default wherever settings guard Claude's GitHub tools by name. Femi's configuration matches that condition, so the default flipped for him.

To switch it back on, he passes this option:

```
--use-anthropic-gh true
```

With that in place, the built-in `gh api` is available again on his runner.